**I'm pretty new to this, and I always assumed a step-by-step agent pipeline has to call the same agents for every request. Isn't that what "sequential" means?**

A linear process can change which agents it calls. Anthropic's Building Effective AI Agents guide describes a hybrid pattern named "sequential workflows with dynamic routing," in which a linear process invokes different agent types based on intermediate results, that is, on what earlier steps produced. Its illustrative example is customer service. The workflow might start with classification and then route according to issue complexity, sending the issue either to a simple resolution agent or to a complex multi-agent research team. The steps still run in order, but the agent type invoked after classification differs from one issue to another.